**Q: If the litigation-legal setup interview never gets around to a question, can it just cover that with the `LIMITED DATA` footer?**

No. The cold-start-interview skill of the litigation-legal plugin (GitHub repository anthropics/claude-for-legal) reserves the `LIMITED DATA` footer for thin seed documents, the example memos, templates, letters and briefs that a user supplies during setup. The footer is not for questions the interview never asked. More broadly, the skill forbids writing a practice profile, the configuration file that setup produces, with silent gaps. Every `[PLACEHOLDER]` marker in it should be a deliberate choice by the user to skip, "not a question that scrolled past."